**Paginating with `has_more` and `next_page`**

`has_more` tells a client of the Claude API's legacy Get Per-User Token Usage endpoint (Claude Enterprise plan, `read:analytics` scope) whether another page exists. When it is `true`, pass the opaque `next_page` cursor as the `page` parameter and keep the other parameters unchanged. Here `$NEXT_PAGE` holds that cursor:

```bash
curl -G https://api.anthropic.com/v1/organizations/analytics/user_usage_report \
    -H 'anthropic-version: 2026-10-21' \
    -H "Authorization: Bearer $ANTHROPIC_API_KEY" \
    -d 'starting_at=2026-09-01T00:00:00Z' \
    -d "page=$NEXT_PAGE"
```

A cursor can expire after the data refreshes. The request then returns HTTP 410, and pagination must restart from the first page.